**New to this. What sort of things do people actually type to Claude once Granola is added?**

The Granola listing in the Claude Marketplace suggests four prompts to try:

- "What did we decide about pricing in last week's meeting?"
- "Where do things stand with Acme across all our calls?"
- "Draft a follow-up email from today's call with Acme."
- "What was on the roadmap slide in Tuesday's planning meeting?"

They cover recalling a decision, checking a customer's status over several calls, drafting an email from a call, and recalling a slide. Seeing shared slides depends on Granola's Snapshots feature being turned on, and full meeting history needs a Business or Enterprise plan.